**Q: I figured the most responsive web UI writes each streamed Claude token to the page the instant it lands. Any downside?**

There is one: a render per token can add up to excessive DOM updates. A Claude API stream fires a `content_block_delta` event for each token or chunk, so touching the page on every one means many small writes. For web UIs, consider buffering a few tokens and rendering them together. With a stream object from the Anthropic TypeScript SDK, and `outputEl` as your own page element:

```typescript
let pending: string[] = [];
const flush = () => {
  outputEl.append(pending.join(""));
  pending = [];
};

stream.on("text", (delta) => {
  pending.push(delta);
  if (pending.length >= 4) flush();
});

await stream.finalMessage();
flush();
```

The batch size of 4 is only an illustration. The last `flush()` renders whatever remains in the buffer.